The username and password are entered, yet a university library's systems developer still sees a login complaint. Her cataloging agents run on a self-hosted Managed Agents server, and she is setting up email for risk detection, the feature that reviews agent sessions and reports new high-risk ones. The message in the server log is:

```
the server offers no sign-in form this sender can use
```

The change belongs on the mail server: turn on `PLAIN` or `LOGIN` sign-in there. Either of those two sign-in forms resolves this error. It differs from `the server answered 535`, whose fix is to correct `mail.username` or the password. She asks the campus mail administrator to enable one of the two forms, then restarts the Managed Agents server. The `check-mail` command shows this error as well.